`"continue": false` in the JSON output of a Claude Code `TeammateIdle` hook lets an agent team teammate go idle. `TeammateIdle` runs when a teammate is about to go idle after its turn, and this output wins even when another of your `TeammateIdle` hooks blocks. The text in `stopReason` is written to the teammate's transcript.

```json
{"continue": false, "stopReason": "..."}
```